Diego's remote MCP server for a bike-rental fleet answers signed-out requests politely: a `200` status, a message saying to log in, and a header describing where. Yet when he connects it to Claude, no sign-in ever begins.

The status code is the cause. Claude doesn't honor a `WWW-Authenticate` header on a `200` response, and a `401` is required to start OAuth discovery. The server should answer unauthenticated requests with a `401` whose header points at its protected resource metadata, the document that tells Claude where the authorization server is:

```http
HTTP/1.1 401 Unauthorized
WWW-Authenticate: Bearer resource_metadata="https://mcp.example.com/.well-known/oauth-protected-resource"
```

Diego changes the status to `401` and sets `resource_metadata` to the URL of his own document. The rule holds for claude.ai, Claude Desktop, Claude mobile, Claude Code and Cowork, which share the same authentication infrastructure.